**`ENOENT ... uv_cwd` stack in Claude Code before v2.1.239**

A raw `ENOENT ... uv_cwd` stack on stderr, accompanied by minified bundle source, was how Claude Code versions before v2.1.239 crashed when started from a working directory that had been deleted or moved. Those versions did not print the readable `The current directory no longer exists` message. From v2.1.239, Claude Code shows a readable error for this situation and exits with code 1 before starting the session.